**Claude for Microsoft 365: An Overview**

Claude for Microsoft 365 is Anthropic's product for working with Claude inside four Microsoft applications: Excel, PowerPoint, Word, and Outlook. Each application has its own named version, so the product consists of Claude for Excel, Claude for PowerPoint, Claude for Word, and Claude for Outlook. All four are generally available on all paid Claude plans.

A single conversation connects the four applications. Context carries from Outlook to Word to Excel to PowerPoint, so a task that starts in the inbox can end in a slide deck while Claude remembers what happened in between. According to Anthropic, when the user changes one thing, every open file catches up.

There are two ways to sign in. One is a Claude account. The other is a connection through the organization's existing cloud provider, using credentials from one of three platforms:

- Microsoft Foundry
- Amazon Bedrock
- Gemini Enterprise Agent Platform

Anthropic states that the product works within an organization's existing compliance framework.

Claude for Microsoft 365 also follows the formatting already present in a file. It inherits the user's heading styles, slide masters, formula conventions, and numbering, and a single section can be edited without disturbing the rest of the file.